"Is this signed statement actually about us?" A drone-survey company's script answers by comparing the statement's first line with `organization_uuid` from an Activity Feed event, which means one API response is vouching for another. In the Access Transparency transparency log (beta, Compliance API), that first line of a checkpoint is the log's origin, and the verifier is expected to derive the expected value independently.

Open the Organization page in the Claude Console (`platform.claude.com/settings/organization`), copy the organization UUID, and build the string yourself:

```text
axt.anthropic.com/<organization UUID>
```

The feed's `organization_uuid` holds the same value, but it is the wrong place to take it from. The UUID is what makes a checkpoint yours, so it must not come from the API under verification. The origin string should never be read from a response either.